# How to get a first investigation memo from the employment-legal plugin

The employment-legal plugin in Anthropic's claude-for-legal GitHub repository includes an internal-investigation skill, a shared framework that keeps a log of interviews, documents and attorney notes for each matter. Mode 4 of that skill turns the log into a memo.

**1. Start the mode.** Run the command below, or say "draft the memo" or "update the memo".

```
/employment-legal:investigation-memo
```

**2. Clear the readiness check.** When no memo exists yet, the skill instructs Claude to read the full log first. Claude is told to hold off on drafting, and to warn the attorney, until three conditions are met:

- Every open issue has at least one log entry.
- Entries exist for the complainant and for the respondent.
- The sources checklist has been reviewed, with any high-priority open items flagged.

**3. Expect a fixed structure.** The skill describes its template as following standard internal investigation memorandum practice. The memo begins with the work-product header, which differs by user role, and a heading block whose status reads PRELIMINARY DRAFT. The body follows in this order: Executive Summary, Background and Scope, Methodology, Factual Findings, Credibility Assessment, Relevant Policies, Conclusions, Recommendations, Appendix A (Chronology of Events) and Appendix B (Documents Reviewed).

**4. Open the file.** The draft is written to this path, where `[slug]` is the placeholder in the investigation folder's name:

```
~/.claude/plugins/config/claude-for-legal/employment-legal/investigation-[slug]/memo.md
```

**5. Complete the heading.** The To and From lines are left for the attorney to fill in. Like every output of the plugin, the memo is a draft for attorney review and not a legal conclusion.